To tell one Claude call from another, a parking-garage chatbot hashes the prompt text and writes the hash to its application log. Drivers ask "Are you open on Sunday?" all day, so many log lines end up with identical hashes.

The chatbot runs on Claude Models on Google Cloud (Anthropic managed), meaning the Claude API run by Anthropic and reached through a Google Cloud project. Successful responses from this offering carry a `request-id` header. The developer can read that header from the HTTP response and log its value next to the driver's question in place of the hash.

The header is stated for successful responses, so the logging code should cope with its absence when a call fails instead of assuming that a value is always there.